**Questions and Answers for a Company Opening International Branches**

*We are based in Toronto. Is Claude accessible here and in our other North American branches?*

Yes. Canada is a supported location for Claude, and so are Mexico and the United States.

*Our next branch may be in Stockholm, Zurich or Amsterdam. Does the choice affect access to Claude?*

Sweden, Switzerland and the Netherlands are all supported, so any of the three works. Elsewhere in Western and Northern Europe, people can access Claude in Austria, Belgium, Denmark, Estonia, Finland, France, Germany, Iceland, Ireland, Latvia, Liechtenstein, Lithuania, Luxembourg, Monaco, Norway and the United Kingdom.

*Which East and Southeast Asian locations could host a branch that uses Claude?*

Fourteen could. Singapore, Japan, South Korea and Taiwan are on the list, together with Brunei, Cambodia, East Timor, Indonesia, Laos, Malaysia, Mongolia, the Philippines, Thailand and Vietnam.

*Does Oceania mean only Australia and New Zealand?*

It covers much more. Besides those two, Claude is available in Papua New Guinea, Fiji, the Solomon Islands and Vanuatu; in Kiribati, the Mariana Islands, the Marshall Islands, Micronesia, Nauru and Palau; and in Samoa, Tonga and Tuvalu.

*What about a network spanning Mexico City, Helsinki, Manila and Auckland?*

Those cities are in Mexico, Finland, the Philippines and New Zealand. Each of the four countries is a place where Claude can be accessed.